After an application hands Claude an instruction on the managed harness, Claude runs the tools on its own and results arrive as a stream over server-sent events (SSE). The instruction going in, the tool results and the status updates along the way all belong to one category of message between application and agent. Claude Managed Agents, which is in beta, names these messages events, one of its four core concepts.